"No guarantee of benefit; participants may receive placebo" is a statement that the clinical-trial-protocol skill in Anthropic's anthropics/healthcare repository lets Claude include, because the skill calls for realism about what participants may gain. In the near term that means symptom improvement (naming symptoms, size and timing), disease control or regression, access to a novel intervention and close study monitoring. Over the longer term it means durable response or lasting disease control, better quality of life, less need for other treatments and knowledge that generalizes to future patients. All of this belongs to the Known Potential Benefits subsection.